**What endpoints does the Claude Compliance API offer for artifacts?**

The Artifacts resource in the Claude Compliance API has two, and both use the GET method. Each one identifies what you want through the path parameter `artifact_version_id`, so you address a specific version of an artifact:

```
GET /v1/compliance/apps/artifacts/{artifact_version_id}
GET /v1/compliance/apps/artifacts/{artifact_version_id}/content
```

The first path returns the metadata that describes an artifact version, such as its title, type, size and creation time. The second path, ending in `/content`, downloads the content of that artifact version.